Adspirer Search Ads is a Claude marketplace plugin for paid search on Google Ads and Microsoft Advertising (Bing Ads) that includes audit, reporting and diagnostic features. It offers wasted-spend audits and Quality Score diagnostics. Its reporting covers three measures: ROAS (return on ad spend), CPA (cost per acquisition) and CPC (cost per click).